**Launch Claude Desktop on Linux as a regular user**

Starting the Claude desktop app as root on Ubuntu or Debian makes it quit. The app, in beta on Linux, should be launched from a regular user's login, so anyone working as root needs to log in under an ordinary account and start it there. A root launch is recognizable by the message `claude-desktop` exits with: "Running as root without `--no-sandbox` is not supported".